Header lists that are computed only from the currently active tools miss a case on the Claude API. Suppose a tool was defined in a message at turn five and withdrawn at turn nine: the turn-five message is still part of the history sent at turn thirty, definition included. Replacement leaves the old definition in place in the same way. Any beta header that the definition's dated tool `type` needs must keep being sent on all subsequent requests, a rule of tools defined by value under `inline-tools-2026-09-15`.